Before running an unfamiliar tool, a developer at a logistics startup likes to read its files. She clones Anthropic's anthropics/launch-your-agent repository and asks where the agent-building instructions are. According to the repo map dated 2026-06-15, the launch-your-agent skill sat in `.claude/skills/launch-your-agent/`. It consisted of a SKILL.md with 4 phases and a references/ folder holding interview, cma-api, examples-bank, overview-template with overview.css, and a build-sheet example. She also wants to know which building blocks the platform offers. As of the same date, `cma-primitives.md` was the full inventory of Claude Managed Agents (CMA) primitives and limits, taken from the live docs, and it included scheduled deployments at `/managed-agents/scheduled-deployments`. Reading SKILL.md shows her the process, and `cma-primitives.md` shows her the parts the process draws on.